**Matching a batch result to its request and outcome**

Code that handles a finished Message Batch needs two answers for each item: which request it belongs to, and how that request turned out. The Message Batches API supplies both on the items you get from `client.beta.messages.batches.results(batch_id)`, a `client.beta` method in the Anthropic Python SDK. A request labeled `question-0` at batch creation comes back carrying that same label in `custom_id`, and its outcome is found in `result.type`.

```python
import anthropic

client = anthropic.Anthropic()
outcomes = {
    result.custom_id: result.result.type
    for result in client.beta.messages.batches.results(batch_id)
}
```